**Two ways an MCP server keeps client caches current**

A Model Context Protocol (MCP) server can keep clients up to date through expiry alone, or through expiry combined with push notifications. In the first setup the client has only the time limit to depend on. In the second, the time limit spares it needless requests while nothing is announced, and a pushed notification invalidates the cache at once. SEP-2549 (created 2026-04-09, status Final, a historical design record) allows both: the time limit is the `ttlMs` field in milliseconds, and notifications are advertised with `listChanged: true` in the server's capabilities.